The scientific-problem-selection skill, part of the Bio-Research plugin in Anthropic's knowledge-work-plugins GitHub repository, builds its framework on one central insight, written as "Problem Choice >> Execution Quality". The skill explains the formula with two cases. Brilliant execution of a mediocre problem still yields only incremental impact, while good execution of an important problem yields substantial impact.